The SDK thread helper for Claude API message threads (beta), created in Python with `client.beta.messages.thread(...)`, applies the per-request field rules for you. On continue requests it leaves out `system` and `tools`. On every turn it sends the fixed fields, such as `model` and the top-level `cache_control`, again.

```python
client = anthropic.Anthropic()

thread = client.beta.messages.thread(
    model="claude-opus-5-6",
    max_tokens=1024,
    cache_control={"type": "ephemeral"},
    system="You are a support agent for Acme. Keep replies short.",
)
thread.send({"role": "user", "content": "Hi! I have a question about an order."})
```